A software company decides to make its first hires in a country where it has never operated. The in-house employment counsel must start planning now and keep the project's progress current over the coming months.

Claude for Legal, Anthropic's set of legal plugins, handles this in employment-legal through a skill called international-expansion. Two commands run on that one skill:

```
/employment-legal:expansion-kickoff
/employment-legal:expansion-update
```

She begins with `expansion-kickoff`, which starts expansion planning for a new country. As the work moves along, `expansion-update` updates the status of the in-progress expansion project. The first command is for a country that is new to the plan, and the second is for a project already under way. Her review is still required, because the plugin's outputs are drafts and not legal advice.